A pottery studio's glaze-recipe assistant sends `anthropic.claude-opus-5-6` as the model name to Amazon Bedrock's `bedrock-runtime` endpoint and gets HTTP 400, with a message that on-demand throughput isn't supported for that model ID.

That string is only the base model ID, which fails alone in most AWS regions. Bedrock wants an inference profile ID, built from a routing prefix, a period and the base ID. For Claude Opus 5.6, one such ID is `global.anthropic.claude-opus-5-6`:

```bash
eval "$(aws configure export-credentials --format env)"

curl https://bedrock-runtime.us-west-2.amazonaws.com/model/global.anthropic.claude-opus-5-6/invoke \
  --aws-sigv4 "aws:amz:us-west-2:bedrock" \
  -u "$AWS_ACCESS_KEY_ID:$AWS_SECRET_ACCESS_KEY" \
  -H "x-amz-security-token: $AWS_SESSION_TOKEN" \
  -H "content-type: application/json" \
  -d '{
    "anthropic_version": "bedrock-2023-05-31",
    "max_tokens": 1024,
    "messages": [{"role": "user", "content": "Hello, world"}]
  }'
```

Claude Opus 5.6 has a second condition. The account needs 30-day data retention turned on unless Anthropic or AWS has confirmed it for zero data retention.